**Automating decisions on connector requests**

Suppose a script should approve or deny the connectors that Claude Enterprise members ask for, or add and lift blocks on such requests. These operations are writes in the beta Connectors API, part of the Admin API, and a Compliance Access Key isn't able to perform them. The credential to give the script is an Enterprise Admin API key holding the write scope for connector requests.